**Files I open in VS Code never land in the editor group that holds my Claude Code tab. I turned off `lockEditorGroups` and that group is still locked. Bug?**

That is expected behavior. When a conversation's tab opens in a new editor group, the Claude Code VS Code extension locks that group, and the lock sends files you open to a different group.

Turning off the `lockEditorGroups` setting only changes what happens next: the extension stops locking new groups. It doesn't release existing locks. Any group that was locked before you changed the setting remains locked until you unlock it yourself. So leave `lockEditorGroups` off to prevent future locks, and unlock the current group by hand if you want files to open in it.